**Q: This morning's scheduled digest from Claude in Slack looked exactly the way I want. Do I have to describe that layout in words to keep it?**

You don't have to. Once a recurring Claude Tag post matches the format you want, you can point Claude at that post directly:

```text
@Claude use the format from your 9am post going forward.
```

This works for anything recurring, such as a monitor or digest that posts to a channel on a schedule. Until a post has the right shape, spell the format out instead: say how long each item should be, which status legend to use and what to leave out, so that the channel can read each post at a glance.